# Decision Guide: How Much to Add to a project-artifact Page for a Software Project

The project-artifact plugin in Anthropic's `claude-plugins-official` repository publishes a project status page. For projects whose workstreams are pull requests, its skill has a supplementary file, `swe.md`. Everything in the main `SKILL.md` continues to hold, and the X.Y numbering of PRs is the only real change from the base template. The file's menu for heavyweight projects is optional, so each addition is a decision.

**Does the project have strict invariants, as a migration might?** If so, "Success criteria" may be renamed "Requirements", with must-haves separated from nice-to-haves. Each item then gets a falsifiable check. A static check reads like "this diff is empty"; a dynamic one reads like "run X with the flag on, observe Y stays flat".

**Is there real architectural content?** An Architecture tab can hold protos, topology and a file-by-file account, with trust boundaries identified as boundaries.

**Have reviews produced findings?** A Findings & fixes tab lists review or adversarial findings as `# · bug · fix` and tucks older rounds into `<details>` elements.

**Is there real content about the rollout?** A Rollout & rollback tab covers the gate ramp, metrics with their thresholds, rollback steps, a "goes wrong at 50%" runbook and a statement of what "done" looks like.

None of the three tabs is required. The rule is to add a tab only when real content exists for it.

**Is there a design doc or spec?** The skill tells Claude to summarize it and link to it, never to replace it. A doc that lives at a `claude.ai/code/artifact/...` address is read with WebFetch.

**Does the change ship behind a build flag?** Claude locates the flag in the repo's feature-flag system and places it in the page's status banner.